**Text of the `CLAUDE_SDK_MCP_TOOL_SCHEMA_UNCONVERTIBLE` warning**

`CLAUDE_SDK_MCP_TOOL_SCHEMA_UNCONVERTIBLE` is the warning that the TypeScript Claude Agent SDK emits when an SDK MCP server, one created with `createSdkMcpServer()`, drops a tool whose input schema can't become JSON Schema. It opens with this text:

```text
Tool "<name>" on SDK MCP server "<server>" was left out of the server's tool list, because its input schema cannot be converted to JSON Schema
```

Next comes the conversion error's message, when the error has one. The warning ends by saying what to check and change.